# Worked Example: A Broken Heater and an Eviction Case

A law clinic student has a tenant facing eviction for nonpayment and doesn't know where to begin. That is one of the uses for `research-start`, a skill in the legal-clinic plugin of Anthropic's anthropics/claude-for-legal repository; the others are wanting a roadmap and needing gaps found in existing research. The student types:

```
/legal-clinic:research-start "habitability defense to nonpayment eviction in [State]"
```

**Framing.** The skill rejects a topic as wide as "eviction defenses," and a request containing several questions would be split up with the student and taken one at a time. Here the question becomes whether a broken heater qualifies and whether the tenant had to give written notice.

**Statutes.** Claude lists those that are likely relevant, says explicitly that they are likely rather than confirmed, and labels them UNVERIFIED. The skill's examples are the state Landlord-Tenant Act and the local housing code, followed by this tag:

```
[VERIFY each citation is current and correct — codes get renumbered]
```

**Case law.** The student receives areas, not case names, and finds the cases independently: the leading decision establishing the implied warranty of habitability; what conditions qualify, heat specifically; procedural prerequisites (notice, withholding rent, escrow); and the remedy, either an offset against rent owed or a separate damages claim.

**Searches.** Terms are offered for Westlaw or whatever tool the clinic uses. For Westlaw:

```
"warranty of habitability" /s heat! & [State]
```

For CourtListener:

```
implied warranty of habitability AND (heat OR heater) AND [State]
```

Both are starting queries, and the student refines them according to what comes back.